# Troubleshooting: an MCP `subscriptions/listen` request gets no result

**Applies to:** Model Context Protocol (MCP) clients on specification version 2026-07-28.

**Symptom 1: the stream is open, but no result has come back.** This is expected. A `subscriptions/listen` request opens a long-lived stream, and its result, the `SubscriptionsListenResult`, is sent only when the server tears the subscription down gracefully, as during a server shutdown.

**Symptom 2: the connection dropped and no result ever arrived.** An abrupt transport close carries no response, so the client has nothing further to wait for.

**Symptom 3: a result arrived, and it is unclear which stream ended.** A graceful close comes as a `SubscriptionsListenResultResponse`, the successful JSON-RPC response to the listen request:

```json
{
  "jsonrpc": "2.0",
  "id": "listen-1",
  "result": {
    "resultType": "complete",
    "_meta": {
      "io.modelcontextprotocol/subscriptionId": "listen-1"
    }
  }
}
```

Read `io.modelcontextprotocol/subscriptionId` in `_meta`. It names the stream being closed, and its value is the JSON-RPC ID of the request that opened that stream, so it equals the response's `id`. The stream's notifications carry the same key.

**Symptom 4: the parser rejects a result that has no `resultType`.** That field tells the client how to parse a result object. A server implementing 2026-07-28 MUST include it, so its absence there is a server bug. Servers on earlier protocol versions do not send it, and for their results the client MUST treat the missing field as `"complete"`.